A customer tells a machine shop's estimator that the new flange is like an earlier one, only longer. The estimator would like to reuse the old model and its tolerances.

Path B of `rfq-to-quote` in Claude for Manufacturing adapts a prior part's model, but the customer's drawing remains the geometry. Every dimension and tolerance on the geometry estimate is read from the drawing and cites its view and zone. A tolerance is never carried over from the prior part.

Path B fits a line only where every difference between the prior part and the drawing is a driving parameter of the prior model. Claude is told to compare them first and list each change as *parameter: prior value → drawing value, drawing view and zone*. A feature only the drawing has, a feature only the model has, or a dimension no driving parameter controls rules path B out.